# Decision guide: how should an MCP server get a piece of input?

A Model Context Protocol (MCP) server on protocol version `2026-07-28` can obtain a value in several ways. One of them is elicitation, a client feature that lets the server pause a request and ask the user for input. Four questions settle which route fits.

**Can the model take the value from the conversation?** Make it a tool parameter. If the user has already named a flight, the model can pass it as an argument to the tool.

**Does the user have to decide or provide something while the request is being processed?** Use elicitation. Confirming a deletion is one such case, and choosing between two customers who both match a search is another.

**Is the value sensitive?** Elicitation has two modes. Form mode has the client collect structured data against a schema, and URL mode gives the user a URL to open. Passwords, API keys, access tokens and payment credentials must not be requested in form mode. URL mode is the place for them, because the data stays out of band and passes through neither the client nor the LLM context.

**Is the value a directory or file?** Send it through tool parameters, resource URIs or server configuration. These are the alternatives for new implementations to the roots client feature, which is deprecated as of `2026-07-28` and scheduled for removal.

After choosing elicitation, check what the client supports. Each request declares modes in its `elicitation` capability, and a server must not use any other mode.

| Declared capability | Modes the server may use |
|---|---|
| `{}` | form only |
| `{ "form": {}, "url": {} }` | form and URL |

When the needed mode is absent from the declaration, the server returns a `MissingRequiredClientCapabilityError`.